A roofing estimate tool sends site photos to Claude from Java. Switching the request to the beta endpoint, the developer reasons that since the types gain a `Beta` prefix, the method must too, and types `addUserMessageOfBetaContentBlockParams`.

That name is wrong. The Claude Java SDK uses one method name, `.addUserMessageOfContentBlockParams(...)`, on both `MessageCreateParams` builders. What changes is the item type in the list.

The non-beta builder, used with `client.messages()`, takes `ContentBlockParam` items. The beta builder, used with `client.beta().messages()`, takes `BetaContentBlockParam` items:

```java
// beta MessageCreateParams.builder()
.addUserMessageOfContentBlockParams(List.of(
    BetaContentBlockParam.ofImage(BetaImageBlockParam.builder()...build())))
```

The `...` stands for the image's own builder calls. The import also has to match the client path: `com.anthropic.models.beta.messages.MessageCreateParams` for beta calls, `com.anthropic.models.messages.MessageCreateParams` otherwise.